The **Allowed websites** field in Claude Tag's Salesforce connect form holds the host of the Salesforce org, for example `yourcompany.my.salesforce.com`. When the form opens, the field displays an example host, and that example can't resolve. The admin therefore has to type the org's real My Domain host into it first and only then click **Connect** to save the connector.